Before exchanging any code in Linked billing (beta), prove two things about the incoming callback: that the browser which started the approval is the one returning, and that Claude issued the redirect. A missing or mismatched proof ends the flow. Passing both checks still doesn't mean success, because a callback with `error` instead of a code created no connection. The browser proof is `state`, compared with your stored value, and the origin proof is `iss`, checked here in Python:

```python
if params.get("iss") != "https://identity.anthropic.com/users":
    raise ValueError("iss does not match")
```